# Who fixes it? Assigning non-retryable Claude API failures in a batch job

A nightly job that calls the Claude API gains nothing by resending requests that failed with 400, 403, 404 or 413, since none of these is retryable. Use this guide to send each failure to the right owner.

**To the organization's administrator: 403 `permission_error`.** One cause is that the credential belongs to an organization or workspace that lacks permission for the operation, and the place to look is the access and workspace settings in the Console. Rarely, the denial comes from the model server after the API's access check has already passed. That variant reads `Access to this model requires an access grant your request does not have.`

**To whoever maintains the job's configuration: 404 `not_found_error`.** Candidates are a mistyped model ID (`claude-sonnet-4.6` for `claude-sonnet-4-6`), an ID that has been retired, a wrong endpoint, or a real model that the organization has no access to.

**To the input pipeline: 413 `request_too_large`.** Either the whole request body is beyond the maximum size or its image data is too big. The pipeline can resize or compress images, cut older conversation history, or break large documents into chunks.

**To the code that assembles messages: 400 `invalid_request_error`.** On API version `2026-10-21`, check where content blocks are placed:

| Block | Message role | Result on `2026-10-21` |
| --- | --- | --- |
| `document`, placed directly in the message | `assistant` | 400 |
| `text` with non-empty `citations` | `user` | 400 |

The request has to be rebuilt without these placements before it goes back into the queue.